`anthropic-thinking-prefix-mismatch` can fail to reach you even when a replayed thinking block really did break. This unpublished Claude API response header, which explains a preserved-thinking mismatch, can be missed on streamed responses, and a partner cloud's proxy is not guaranteed to forward it. One visible effect is that the replay script `drop_block_probe.py`, run with `--stream`, may print no "why:" line. Read a missing header as a missing diagnosis only. It says nothing about whether the conversation broke.